**Our fallback logic replaces the advisor model mid-session if the first one has trouble. That's just a string change, so nothing else is affected, right?**

It affects two things. First, the advisor model determines the result type in the advisor tool beta (Messages API). Moving from `claude-opus-5-6` to `claude-opus-4-8`, for instance, changes results from the encrypted `advisor_redacted_result` to the plaintext `advisor_result`. Branch on `content.type` and support both, reading `text` only from the plaintext variant and sending every block back unchanged.

Second, `model` lives in the tool definition, so replacing it is an edit to `tools`. That matters when the conversation contains thinking blocks, so review the multi-turn rules for that case before enabling the fallback. The replacement must also form a valid pair with your executor model.